Tomás administers Claude Enterprise for an insurance brokerage. One morning he opens a role he built months ago and sees "All connectors" set to "Always allow," a value he never chose. He worries that staff suddenly gained access to tools.

They didn't. When Anthropic enables connector permissions for an organization, every existing custom role is seeded with the "All connectors" grant at "Always allow." That is the most permissive grant, so at enablement the organization-wide tool policy alone determines each member's effective ceiling. Members neither gain nor lose access at that moment.

The seeded value is a baseline to narrow from. In his first configuration pass, Tomás opens each role under Organization settings > Roles, selects the Connectors tab and lowers connectors to "Needs approval" or "Blocked" where wanted. Roles created new behave differently: they default to "Needs approval" on every connector.